# Reading INC-2024, a Fictional Incident Thread in the On-Call Kit

Anthropic's GitHub repository `anthropics/oncall-kit` keeps a corpus of incident threads for use as test fixtures in the directory `test-fixtures/corpus/threads/`. One of them, `INC-2024.md`, carries the heading "INC-2024 — 2026-05-28 (FICTIONAL — test fixture)". The events in it are invented and do not describe an incident that happened. The file imitates a chat channel, and its messages can be read one stage at a time.

**Alert.** At 08:31 on 2026-05-28, an account called alerts-bot reports that `runner-orphans` is firing and points readers to #ci-alerts.

**Acknowledgement.** A responder named Priya Shah answers "on it." Every later message in the thread is hers.

**Investigation.** She lists what she looks at: `runner.available` by pool, the autoscaler logs, and a command that she marks as read-only:

```
kubectl get nodes | grep NotReady
```

Her next message says she checked node image and driver versions against the last known good ones.

**Root cause.** The diagnosis takes one line: "root cause: orphaned agents accumulating slowly."

**Fix.** The remedy is equally short: "fix: reaped; fixed teardown."

**Resolution.** The final message, stamped +16m, reports that metrics are back to baseline and that she is resolving the incident.

Taken together, the seven messages cover a complete arc from alert through investigation, root cause and fix to resolution. The file also opens with a 2026 Anthropic PBC copyright notice and an Apache-2.0 license identifier.